Mei, a longtime Linux user, runs Bash on her new Mac. Out of habit she added Claude Code's install folder to PATH in `~/.bashrc`, but each fresh Terminal window still can't find `claude`.

The line is in a file that never gets read. Terminal on macOS launches Bash as a login shell, which ignores `~/.bashrc` and reads only the first of `~/.bash_profile`, `~/.bash_login`, or `~/.profile` that exists. For Bash on macOS, the Claude Code line belongs in `~/.bash_profile`:

```bash
printf '\nexport PATH="$HOME/.local/bin:$PATH"\n' >> ~/.bash_profile
source ~/.bash_profile
```

Mei should check one thing before running this. If she has a `~/.bash_login` or `~/.profile` and no `~/.bash_profile`, she should put the line in the existing file and not create `~/.bash_profile`. Afterward, `claude --version` confirms the fix.